**Asking Claude for small test tasks in a fixed JSON shape**

To get three compact AWS tasks in a predictable format, a prompt can spell out each of those properties. It asks for AWS-related tasks needing Python, JSON, or Regex solutions. It restricts them to what a single Python function, a single JSON object, or little code can solve. It shows a sample array whose objects look like `{"task": "Description of task"}`, and it ends with "Please generate 3 objects." This is how the prompt inside the Python function `generate_dataset()` is built in the Claude Academy course "Claude with Amazon Bedrock".